Repair requests from tenants are sorted by a Claude API service at a property management company, and its developer wonders why the speed-up plan spends money running the current setup twice. In a measured latency search, where many latency changes are weighed on an eval, the gap between those two baseline runs is the noise, and several later calls depend on it.

On quality, a configuration (one combination of model, effort and thinking) whose point estimate lands within the noise of the quality bar gets another pass over the tasks before any verdict. On cost, a figure per task within the noise of the cost limit counts as within the limit. In the quick first pass, the margin under the bar that drops a configuration can be set from it too, for example the quality noise plus a few points.